# Decision guide: matching an upgrade error to its fix in self-hosted Claude Managed Agents

A failed upgrade of self-hosted Claude Managed Agents follows one recovery pattern: read the logs, fix the cause, and start the new release again. The migration, which changes the database schema before the servers start, is safe to repeat. What differs between failures is the fix, and the message tells you which one applies.

**If the log says `servers of another release are still running`:** The migration was refused, and your database wasn't changed. Go back to the upgrade step that stops running work, repeat from there, and confirm that every server stops. A server that didn't shut down cleanly still counts as running for 20 seconds, so wait that long.

**If the log says `has invalid keys`:** A message like `'server' has invalid keys: {setting}` names a setting that doesn't exist in the release you're starting. Remove the setting and issue the same command again. On Kubernetes, look under `server.config` in the server values file.

**If Helm reports a conflict on `.spec.replicas`:** Something other than Helm made the last change to the replica count. Check the list of conflicting fields. When `.spec.replicas` is the only one, repeat the command with `--force-conflicts` added.

**If the migration log keeps printing `a migration still waits for {lock}` or `the database ended a migration's wait for {lock}`:** A different transaction is holding up the migration. The preferred choice is to let it finish. Ending it is possible, but its uncommitted work is discarded.